Which of a session's threads belong to a dynamic workflow run? In Claude Managed Agents (beta), they are the ones whose `workflow_run_id` isn't null; every other thread has null there. A null `parent_thread_id` likewise identifies the primary thread, which the thread list also returns. Each entry reports an `id`, an `agent`, an `archived_at` value and a `status` of `running`, `idle`, `rescheduling` or `terminated`, and may include `stats` and `usage`. The object holding all of this is `SessionThread`.